**Q: To save space I trim Claude's thinking text before sending the conversation history back. Now I get a 400. Why?**

Editing the block causes it. In the Claude Messages API, thinking blocks must be passed back unmodified and in their original order, and a modified block results in a 400 `invalid_request_error`.

A thinking block in a request has three fields: `type: "thinking"`, the `thinking` text as the API returned it, and the `signature`. The signature must be exactly the value from the previous response, because it is used to verify that Claude generated the block.

```json
{"type": "thinking", "thinking": "<text as returned>", "signature": "<signature as returned>"}
```

Store each block as it arrives, and don't shorten, rewrite or reorder it when you rebuild the `messages` array.